Rewriting `messages` for each model is the wrong response when a routed Claude conversation loses reasoning on a cheaper or fallback model. All models should receive identical `messages`; the sole permitted difference is omitting mid-conversation `role: "system"` messages for a model that does not accept them. The loss comes from which model read the `thinking` blocks, not from a changed history, so history changes cannot restore it. Preserved thinking labels this case `model_binding_mismatch`.